The `page` query parameter is the pagination cursor of the Claude API's beta List Eligibility Lists endpoint, `GET /v1/user_profiles/eligibility_lists`, which only Anthropic-approved platforms can call. Omit `page` to receive the first page of versions. For each later page, copy the `next_page` value from the previous response into `page`. A `next_page` of `null` signals that no results remain. Below, `$NEXT_PAGE` holds the cursor from the prior response.

```bash
curl -G https://api.anthropic.com/v1/user_profiles/eligibility_lists \
    -H 'anthropic-version: 2026-10-21' \
    -H 'anthropic-beta: platform-efs-attestation-2026-11-05' \
    -H "Authorization: Bearer $ANTHROPIC_API_KEY" \
    -d 'policy=efs_edc_20261119' \
    -d "page=$NEXT_PAGE"
```